Whether a store-purchased Claude subscription can be converted to the Team plan in place, keeping its organization ID, depends on which store sold it. Pro or Max bought through the Apple App Store defaults to a separate Team organization. In-place eligibility does extend to subscriptions that were purchased through the Google Play Store.